**Why do the Claude Opus 5.6 compaction examples use `max_tokens=16000`? Our answers run a few hundred tokens, so that seems excessive.**

The number is sized for the summary rather than your answers. With threshold compaction, a beta Messages API feature enabled by the `compact_20260112` edit and the `compact-2026-01-12` header, the API writes a summary of older context inside an ordinary request, and that request's `max_tokens` caps the summary too.

Claude Opus 5.6 (`claude-opus-5-6`) writes long summaries, so set `max_tokens` to 16,000 or more on that model. Going lower risks a summary that is truncated or absent, with no error returned. One exception raises the floor: at the `xhigh` or `max` effort level, use at least 64,000 and stream the response.